**Q: Node service, schema is an ordinary object literal. How do I get a parsed result from Claude rather than a string?**

In the Anthropic TypeScript SDK, wrap the object with `jsonSchemaOutputFormat()` from `@anthropic-ai/sdk/helpers/json-schema` and give it to `client.messages.parse()` as `output_config.format`. That turns on structured outputs, which make Claude's reply follow the schema, and the parsed value arrives in `response.parsed_output`. Zod isn't required.

```typescript
import { jsonSchemaOutputFormat } from "@anthropic-ai/sdk/helpers/json-schema";

const client = new Anthropic();

const response = await client.messages.parse({
  model: "claude-opus-5-6",
  max_tokens: 1024,
  messages: [{ role: "user", content: "Extract the name: Ana Ruiz wants a demo." }],
  output_config: {
    format: jsonSchemaOutputFormat({
      type: "object",
      properties: { name: { type: "string" } },
      required: ["name"],
      additionalProperties: false
    } as const)
  }
});

console.log(response.parsed_output);
```

One limit: unlike `zodOutputFormat()`, this helper doesn't validate the response, so it won't catch violations of constraints the API doesn't support, such as `minimum`.